**Changing an `extraKnownMarketplaces` entry to use a new source**

An `extraKnownMarketplaces` entry in user or managed settings declares a plugin marketplace and its source, and Claude Code refuses to add that marketplace name from a different source. To use a new source, edit or remove the entry, then add the marketplace again. If managed settings hold the declaration, ask your administrator.